An engineer on a warehouse-automation team has wrapped her terminal commands in a small script that attaches a beta header whenever she inspects an agent. With the `ant` CLI for the Claude API, that wrapper is redundant. Resources that are in beta, including agents, sessions, deployments, and environments, sit under the `beta:` prefix, and commands in that namespace send the right `anthropic-beta` header for the resource automatically.

```bash
ant beta:agents retrieve --agent-id agent_01...
ant beta:sessions:events list --session-id session_01...
```

Neither command needs a header from her. The `--beta <header>` flag exists for one purpose: overriding the default header. She would use it if, for example, she wanted to opt into a different schema version.